**`claude-science serve`**

`claude-science serve` starts the Linux version of the Claude Science desktop app on a machine where it is already installed.

```bash
claude-science serve
```

On first launch, the command prints a local URL immediately and then carries on setting up the starter Python and R environments. The app has closed and is no longer offered for download; access to it ended on December 16, 2026 (January 8, 2027 for Enterprise), and Claude Science is now in Claude.